**Just getting started here. The web app swapped me from Opus 5.6 to a different model mid-chat. Would I avoid that by using the desktop app or Claude Code?**

No, those products behave identically. What you saw is automatic model switching: when safety checks flag a request to Claude Opus 5.6, Opus 5.5, or Opus 5, Claude may re-run it on a less capable model in the same conversation. It works the same way in:

- Claude on the web
- Claude Mobile
- Claude Desktop
- Claude Cowork
- Claude Code
- Claude Design
- Claude for Microsoft 365
- Claude Tag
- Claude Science

The exception is the Claude API, where model switching works differently: it isn't active by default, and customers must opt into fallbacks and configure them.